Google's Remove outdated content tool can speed up the removal of a shared Claude chat from Google search results. It is used after turning off sharing for the chat's public link (Free, Pro, Max, and Ultra plans), through Share menu > set to Private or Settings > Privacy > Shared chats. When a third-party site has saved a copy of the chat, the user needs to contact that site directly.